**I thought the customer's approval click is what sends the "linked" email. Why did a customer who approved twice get only one?**

The trigger is the code exchange, not the click. In Linked billing (beta, Claude Platform), the linking email goes out when your back end exchanges the code after the customer approves. If the customer approves and your back end never exchanges the code, no email is sent. A customer who approves again while still linked gets none either, which matches a second approval on a live connection.

Emails about linking and unlinking point to the customer's Linked platforms page. Anthropic doesn't guarantee that any email is sent or delivered.